Twenty strict tools is the ceiling on Claude Fable 5.2, so an agent that declares 21 of them gets a 400 error there, though that count is far below the 256 that Claude Opus 5.6 permits. The strict tool count is only one of the lower limits, and a request over any of them fails the same way. These caps are the schema complexity limits of structured outputs, and requests moving off Claude Opus 5.6 need checking against them.